# Code review: a CI step that checks an MCP server with the Inspector CLI

A pull request adds this script to test a stdio Model Context Protocol (MCP) server:

```bash
mcp-inspector --cli node build/index.js --method tools/list --tool-name mytool
mcp-inspector --cli node build/index.js --method tools/call
mcp-inspector --cli node build/index.js --method skills/list
```

**All lines.** `mcp-inspector` is the installed binary, and this runner has no global install of the MCP Inspector. Start each command with `npx @modelcontextprotocol/inspector` in its place.

**Line 1.** `tools/list` needs no companion flags, and `--tool-name` is not one it accepts. The CLI will not skip over it. A method-specific flag on the wrong method is a usage error with exit code `1`, and the message names the methods that own the flag. Drop it. Since this is CI, add `--strict`, which turns the schema portability check of `tools/list` into a gate.

**Line 2.** `--tool-name` belongs here, because `tools/call` requires it. Arguments are optional and go in `--tool-arg` or `--tool-args-json`. If a load test is wanted later, `--load` makes `tools/call` run repeatedly.

**Line 3.** The command is valid as written, since `skills/list` has no required flags. Adding `--verify` checks the skills that come back. `skills/get` offers the same option for a single skill and requires `--uri`.

Revised script:

```bash
npx @modelcontextprotocol/inspector --cli node build/index.js --method tools/list --strict
npx @modelcontextprotocol/inspector --cli node build/index.js --method tools/call \
  --tool-name mytool --tool-arg key=value
npx @modelcontextprotocol/inspector --cli node build/index.js --method skills/list --verify
```